**Finding an organization's Messages API rate limits**

To see which rate limits apply to your organization's use of the Messages API, send a GET request to the rate limits path under `/v1/organizations`:

```
GET /v1/organizations/rate_limits
```

The Claude API documentation describes the operation in one line: "List Messages API rate limits for your organization." It appears among the beta organization endpoints, on the Rate Limits page, under the name List Organization Rate Limits.